Two separate lists of desktop extensions show up in the Compliance API activity feed, `GET /v1/compliance/activities`. One is the global blocklist: an extension that goes onto it is recorded as `desktop_extension_blocklisted`, and one that comes off it as `desktop_extension_unblocked`. The other is the allowlist that belongs to an organization, where an addition is `desktop_extension_allowlisted` and a removal is `desktop_extension_removed_from_allowlist`.